**Q: Nobody marked our anodizing row as single source, but only one supplier is approved on it. I'd expect Claude for Manufacturing to flag that anyway. Does it?**

Yes, the `supplier-quote-request` skill is written to catch that. It treats a commodity as single source in either of two cases: its row in the `### Approved suppliers` table is marked so, or it has exactly one approved supplier. Claude is told to count this in code from the table rather than reading the note alone, and to flag it loudly and first.

The most serious version is when the only approved source is the implicated supplier, the one behind a supplier-caused flag that triggered the sourcing event. The skill says to state that before the package.